**The fallback that handles unfamiliar values**

Dropping `thread` and sending the entire conversation is the prescribed move when a Claude message thread (beta) error lists a cause your code has never seen, because the API can add new ones. For a known cause, removing the named feature is the alternative, though a second rejection can follow since each error reports just one of the conditions that apply. The cause comes in `error.details.unsupported`, a field that isn't always present, on the 400 error `thread_unsupported_request`.